A retail chain tags outgoing model traffic with a department code so that its proxy can sort the calls. After a developer adds the code `0042` to the settings file of a self-hosted Claude Managed Agents server, the server no longer starts.

She used the right setting. `inference.headers` is a map of header name to value, and the server adds those request headers to every model call. It has no default and no environment variable, so it can be set only in the file.

The problem is the missing quotes. The server refuses to start on an unquoted value that YAML doesn't read as text, and `0042` and `true` are both examples. Every fixed value should be quoted, as with these two header names that she chose herself:

```yaml
inference:
  headers:
    x-department: "0042"
    x-internal: "true"
```

A restart of the servers applies the corrected file.